A manufacturing engineer asks how Claude could know what his particular shop can make when it reads a customer's request. The customer-inquiry-intake skill in the Claude for Manufacturing plugin has Claude find the plant setup first. From the task's own folder, never using `cd` into the plugin, Claude runs:

```
python3 -I <this skill's folder>/../../shared/scripts/plant_setup.py find
```

Claude does the `setup_page_first` step, then reads the profile at `profile_path` and any rate at `rates_path`.

Two configuration inputs come from `## Plant context`: the plant capability profile, captured during the `onboarding` skill, and the plant constraint set. Actual cost on comparable prior jobs comes from the `production_work_orders` actual-cost columns in the plant's dataset, fed by NetSuite, Infor M3 or any ERP that `custom-connector` mapped.